**Customer-owned bucket: what first use does**

A customer-owned bucket is the storage that you supply for Enterprise Frontier Safeguards (EFS), in beta on Claude Platform. Its first use by a workspace has a lasting effect: the bucket becomes tied to the organization that the workspace belongs to. Treat the tie as permanent, and confirm that you have the right bucket and the right organization before you save the workspace's storage selection in the Claude Console.